The general counsel of a consumer electronics company notices that her team sends every angry letter to an outside firm, whether it is a credible claim or a form complaint. She wonders whether that habit makes sense.

The demand-received skill in Anthropic's claude-for-legal litigation-legal plugin starts from the view that it does not. It calls inbound demand letters "the bread and butter of an in-house litigation practice" and holds that only a small fraction need escalation. Most can be handled with a structured response or with a holding letter, a short acknowledgment that buys time to investigate. In the skill's words, "The failure mode is treating them all alike." For that reason `/demand-received` triages each letter, cross-checks it against the portfolio of matters, and produces response options, so that each letter is sorted before anyone chooses how to answer it.